Discarding invalidated reasoning keeps Claude Fable 5.2 requests succeeding, but at a price: the model proceeds without those thinking blocks, and output tokens can go up. For that reason the behavior is suitable only until the code that edits earlier turns is repaired. It is selected by setting `prefix_mismatch_behavior` to `"drop_block"` and sending the `thinking-binding-controls-2026-08-01` beta header. Where a prefix mismatch in production always signals a bug, leave the setting alone so that its default, `"error"`, applies.